A sparse git worktree created by Claude Code always contains lock files, `tsconfig.base.json`, `package.json`, and the other files at the repository root, but a root-level directory appears only when it is listed. That rule applies to `.claude` too: leave it out, and the root's `.claude/rules/` and `.claude/settings.json` are missing from the worktree. The list that controls this is `worktree.sparsePaths`, whose entries are directories rather than single files:

```json
{"worktree": {"sparsePaths": [".claude", "packages/api", "packages/shared"]}}
```